# Troubleshooting Claude Whiteboards

Claude Whiteboards is Claude's shared board for working through ideas, and it is in beta.

**I can't find whiteboards at all.**
Check your plan. The beta covers Pro, Max, Ultra, Team, and Enterprise on web, Claude Desktop, and Claude Mobile, and it hasn't reached Claude for Teachers yet. On Enterprise, the feature stays off until it's turned on in Organization settings > Artifacts, while Team plans have it on by default.

**My plan is eligible, but whiteboards are still missing.**
Two data-control limitations apply at launch. Organizations with HIPAA-ready configurations can't use Claude Whiteboards. Organizations with zero data retention for Claude Code can't use it in Claude Code; they can use it in chat and Cowork, where it isn't covered by zero data retention.

**I dictated, but Claude didn't respond.**
Stopping dictation doesn't send anything. After you select the microphone a second time or press Escape, the words wait in the chat box. Select the send button or press Return to deliver them. The microphone sits next to the send button.

**Claude isn't using information from my connected apps.**
That is a beta limitation at launch. Claude works from what's on the board and doesn't draw context from connected apps, so put the details it needs onto the board.

**I can't open a saved file as a board.**
Importing a board from a file isn't supported. You can save a board as a PNG by clicking "Share," going to "Export," and choosing PNG, and you can add pictures and videos to a board.